A real-estate listing writer wraps all of its back-end calls in one retry helper that waits and resends after any `503`. The developer wonders whether this suits both looking up a customer's connection and disconnecting a customer.

For Linked billing in Claude Platform OAuth (beta), the status check, `GET /v1/user_profiles/{id}`, can be retried with backoff after a `503`. The unlink endpoint, `POST /v1/user_profiles/{id}/unlink`, needs its own path, because a `503` there might mean only some connections ended. A connection is the record tying a customer's Claude organization to their user profile.

The developer should send a revocation request to `auth.claude.com`, using the app's client authentication, for each `connection_id` stored before the failed call. This works at any time and spares connections made since. Repeating the unlink works within a day, but it also ends newer connections. After a day, a repeat can return `200` with an empty list without revoking what's left.